A person who receives a creation that someone else built with Claude is able to view it, since sharing opens it to anyone. Getting the full experience takes one more step, which is signing in to a Claude account; no particular plan is required, because any plan works. Anthropic set out these terms for shared artifacts in its June 25, 2025 announcement.